Anika runs an interview-practice coach on the Claude API and wants long sessions summarized earlier than they are now. Her first thought is to have it happen at around 30K tokens.

The feature she is using is compaction (`compact_20260112`, beta header `compact-2026-01-12`), which replaces a long transcript with a summary. It fires server-side when the context crosses a token threshold, set by the `trigger` option. The default is 150K tokens, and the minimum is 50K, so 30K is below the allowed range. She can choose 50K or any higher value that suits her sessions.

Compaction has two other configurable options, `instructions` and `pause_after_compaction`. Together with `trigger`, these are its three knobs. Anika should also remember that compaction is lossy by design and that overly aggressive compaction can drop context whose importance shows only later.